Headquarters at a furniture manufacturer has not enabled company-wide activity recording, yet the developer of its room-planner assistant wants to know what she can already query. Her Claude Console organization is linked under the Claude Enterprise parent organization and has Enterprise Frontier Safeguards (EFS).

With the parent's Compliance API off, her organization can use a short list of Compliance API endpoints, and only with a credential restricted to her organization:

| Feature | Endpoints |
| --- | --- |
| Activity Feed, Access Transparency events included | `GET /v1/compliance/activities` |
| Transparency log | Those under `/v1/compliance/transparency_log/` |
| Safety Cases and Safety Notices | Those under `/v1/compliance/review/cases` and `/v1/compliance/review/notices` |
| Flagged messages | `GET /v1/compliance/review/items/{item_id}` |

A Console Admin API key created after the EFS and Enterprise Data Controls terms were accepted carries that restriction. Reading a flagged message takes an access token rather than a key. All remaining endpoints return an error.